**Q: I told the Agent SDK workshop's demo agent that I like bullet points, and now it won't drop it. I thought restarting my terminal would wipe that?**

Restarting doesn't clear it. With `ENABLE_MEMORY = True`, the guided demo in Anthropic's Agent SDK workshop (built on the Claude Agent SDK for Python) stores memories in `memory_store.json`, and they persist through terminal restarts. To clear the saved memories, run the reset command and then start the demo again:

```bash
./workshop reset
./workshop demo
```

On that next run the agent has forgotten your preference. Deleting `memory_store.json` yourself resets the store too, and you can open the file first if you want to see the raw saved notes.